Prompt engineering, the practice of improving the prompt sent to Claude, is one remedy among several for an application that misses its goals. It is not the best solution for every unmet success criterion, nor for every failing eval (an empirical test against such a criterion). Latency and cost illustrate the point: choosing a different model can sometimes improve both with less effort than revising the prompt. A developer looking at a failed test should therefore first ask whether the criterion behind it is best solved through the prompt.